**Node service, Claude Opus 4.6, US routing on Bedrock: what do I install and write?**

*New to Anthropic's tooling, so a complete TypeScript snippet would help.*

Run `npm install @anthropic-ai/bedrock-sdk@0`, then use the package's default export to call Amazon Bedrock's `bedrock-runtime` endpoint:

```typescript
import AnthropicBedrock from "@anthropic-ai/bedrock-sdk";

const client = new AnthropicBedrock({
  awsRegion: "us-west-2"
});

const message = await client.messages.create({
  model: "us.anthropic.claude-opus-4-6-v1",
  max_tokens: 256,
  messages: [{ role: "user", content: "Hello, world" }]
});
```

US regional routing (CRIS) comes from the `us.` at the start of the model ID, and `awsRegion` must name a region that the prefix covers. The `@0` matters: it installs the last major version before API version `2026-10-21`, which models numbered 4.6 or lower don't support on Bedrock. Requests that send it to them can fail with a 400 error.